**A 401 error partway through EFS setup**

An Admin API call can return a 401 error while a platform is configuring Enterprise Frontier Safeguards (EFS, beta) storage for Claude on Google Cloud, for example when retrieving settings some time after signing in with `ant auth login --profile admin --admin`. Admin access tokens from the `ant` CLI last only a short time. The fix is to set `ANTHROPIC_AUTH_TOKEN` again with the same `export` command that set it at first, which calls `ant auth print-credentials`:

```bash
export ANTHROPIC_AUTH_TOKEN=$(ant auth print-credentials --profile admin --access-token)
```